**Pretraining**

Pretraining is the stage in which an AI model learns by predicting "what comes next" across vast amounts of data. Its product, in the words of Claude Academy's course on AI capabilities and limitations, is a document completer. A model that has been through pretraining and nothing else has no concept of helping the person who types to it. Assistant behavior is added on top afterward, through fine-tuning.